**Timeline: a failed batch and its rerun under Common Room's contact-actions skill**

This illustrative sequence shows how the contact-actions skill in the Common Room plugin directs Claude when a seller follows up on an earlier enrollment.

**Monday.** With the seller's approval, Claude enrolls a set of contacts in a sequence and reports the runId that identifies the run.

**Tuesday, new conversation.** The seller asks, "did that go through". Because the run was started elsewhere, Claude reads commonroom_list_action_logs by `mine`. The skill also allows lookups by `contactId`, or by `workflowId` after finding the workflow by name with commonroom_list_workflows. Claude summarizes what it finds in the standard results format.

**Tuesday, findings.** The log shows two failure reasons. Some contacts have no email address, and the skill's fix for a missing email or phone is to skip the contact or to find and save the detail first. Others failed because the provider quota was reached, where the fix is to wait for the reset and then rerun the failed contacts.

**Tuesday, no retry.** Claude does not resubmit anything. The skill says never to retry automatically, since a repeat starts a new run and can enroll contacts twice. The seller decides to skip two of the contacts without emails and has the other addresses found and saved.

**After the quota resets.** Both causes are now fixed, so Claude offers to rerun only the failed contacts, leaving out everyone who succeeded on Monday. The rerun goes ahead once the seller agrees.